Dr. Okafor manages a small research group whose members ask very different questions. One models a system with difficult equations, another studies molecules, and a third tracks current economic and population figures. She wonders whether a single addition to Claude could serve all three.

The Wolfram listing in the Claude Marketplace names three example uses for the Wolfram MCP Server that line up with this work: solving complex differential equations, analyzing chemical structures and querying real-time socioeconomic data. The listing claims that the server gives the AI the "computational brain" needed to deliver verified, high-level technical results that can be trusted. That description is the listing's own claim about the product.

The stated mechanism is that the server integrates Wolfram Language and Wolfram|Alpha, and that queries are converted into Wolfram Language for precise evaluation.